Snow closed the roads, and a participant came to her check-up two days after the allowed dates. The clinic's study coordinator wonders whether this counts as a serious breach of the trial plan.

The deviations section drafted by Anthropic's clinical-trial-protocol skill (anthropics/healthcare repository) separates major from minor protocol deviations. A minor deviation is a departure from the protocol that does not affect safety, rights or data integrity. The skill gives two examples: a visit conducted outside its window, if clinically acceptable, and a minor documentation error.

The condition matters for the coordinator. A late visit fits the minor category only if the delay is clinically acceptable. If it touched the participant's safety or rights, or the integrity of the data, it would fall under the skill's definition of a major deviation instead.